A security team at a software company takes part in two Anthropic access programs, one of them the Cyber Verification Program. Its developer is building an alert-triage agent for staff, with hopes of selling it later, and asks whether safeguards can simply be switched on today.

Enterprise Frontier Safeguards (EFS, in beta) on Claude Models on Google Cloud (Anthropic managed) is open only to eligible organizations. If Anthropic hasn't approved this one, the company applies first.

EFS can be combined with the Cyber Verification Program, but not with some other Anthropic access programs. The second program is therefore an open question, and the team should tell its Anthropic account team or Anthropic support which programs its organizations use.

Staff use fits the internal-use-only limit. Offering EFS to customers would require Anthropic's approval of the company.